**Questions a platform engineer asks before connecting Kubernetes to the Claude API**

*Can a cluster we run ourselves call the Claude API with its own identity?*

Yes. Clusters built with kubeadm, k3s, OpenShift or an on-premise distribution can use Workload Identity Federation (WIF). The credential is a projected service account token, an OIDC JSON Web Token (JWT) that the cluster signs for each pod. The cluster's API server plays the role of OIDC issuer.

*Is this specific to one distribution?*

No. Token projection is part of Kubernetes itself, so every distribution has it. What varies is the issuer URL. On AWS EKS, Google Cloud GKE and Azure AKS, the cloud provider manages that URL. On any other distribution or managed provider, you use whatever URL the cluster reports about itself.

*We run SPIRE. Does that change anything?*

It does. With SPIRE in the cluster, the SPIRE OIDC Discovery Provider takes over as issuer in place of the API server, and the setup to follow is WIF with SPIFFE.

*How do we learn which issuer URL our cluster reports?*

Read the discovery document and extract the `issuer` field:

```bash
kubectl get --raw /.well-known/openid-configuration | jq -r .issuer
```

*What has to be true of the API server?*

It needs the `--service-account-issuer` flag. Most distributions configure it by default, and on kubeadm the value is typically `https://kubernetes.default.svc.cluster.local`. If you cannot see the API server configuration yourself, your platform team can confirm it.

*What access do we need on Anthropic's side?*

Someone must hold permission in the Claude Console to create service accounts, federation issuers and federation rules for your Anthropic organization.